**`eks`, `aks` and `generic`: values of `platform`**

`eks`, `aks` and `generic` are the settings of `platform` in `cma-values.yaml` when self-hosted Claude Managed Agents runs on a cluster other than GKE. They stand for Amazon EKS, Azure Kubernetes Service and any other cluster. Whichever is chosen, the cluster needs the upstream Agent Sandbox controller with its extensions, plus a network plugin that enforces NetworkPolicy. `generic` adds one requirement: a RuntimeClass for gVisor or another sandboxed runtime, named in `runtimeClass.name`.